A platform engineer is checking the connector settings for the Zoom plugin for Claude and sees that Zoom's main server can be reached at two addresses. She needs to know which one to prefer and what the other is for.

The plugin's `zoom-mcp` skill lists one endpoint per transport for the main Zoom MCP server. Streamable HTTP is the recommended transport, and SSE is the fallback:

```text
Streamable HTTP (recommended)  https://mcp-us.zoom.us/mcp/zoom/streamable
SSE (fallback)                 https://mcp-us.zoom.us/mcp/zoom/sse
```

Both share the host `mcp-us.zoom.us` and the path prefix `/mcp/zoom/`, and only the last segment differs. She chooses the `streamable` URL and records the `sse` URL as the fallback. These addresses serve meeting search, meeting assets and recording resources, while Zoom Docs has its own server and endpoints.